Split metadata for OAuth through a Claude Enterprise MCP tunnel assigns each hostname in the authorization server's document according to who calls it. Claude's entries use the route's tunnel hostname: `issuer`, the token and registration endpoints, and any revocation or userinfo endpoint. The `authorization_endpoint` uses a hostname that browsers can reach. Both `jwks_uri` and any introspection endpoint remain on a hostname that the MCP server can reach.